**Getting peer messages onto the Agent SDK stream (TypeScript)**

An app that wants to display messages sent by a teammate, a subagent or another Claude Code session has to receive them first. With no extra configuration, a TypeScript Agent SDK app sees a peer message's `origin` in one place only, which is the result of a turn that the peer message began. To have these messages streamed as replayed user messages, complete with `origin` and the text under `message.content`, set `extraArgs` to `{ "replay-user-messages": null }`.

```typescript
const options = {
  extraArgs: { "replay-user-messages": null },
};
```